The user activity category of the Claude Enterprise Analytics API reports daily metrics for each user of a Claude Enterprise organization. For chat, it covers conversations, messages, projects, files, and artifacts. For Claude Code, it covers sessions, commits, pull requests, lines of code, and tool actions. It also includes Chat and Cowork unified, meaning chat activity and Cowork sessions, along with other Claude products.